Shoppers at an online furniture store sometimes want one sofa shown in detail and sometimes want five side by side. The store's developer plans two tools, one for each case.

For MCP apps, which are MCP servers that render interactive widgets inline in chat, the build-mcp-app skill in Anthropic's mcp-server-dev plugin recommends forking the layout by item count, not by tool count. A single tool accepts `items[]`, and the widget picks the layout: `items.length === 1` gives a detail view, and more than one item gives a carousel.

The skill gives two reasons. The server schema stays simple, and Claude can decide the count naturally. The developer therefore ships one tool, and the choice between a detail view and a carousel lives in the widget's code.